A technology reporter on deadline needs a number from outside Anthropic's own testing to show how its model handles vague coding requests. Anthropic's customer story about Cursor, published July 17, 2026, gives one: Claude Fable 5 scored 72.9% at Max effort on CursorBench, setting a new high. CursorBench is the internal benchmark of Cursor, an AI coding agent that supports every major frontier model, and it was built around the messy, underspecified prompts real engineers write. To quote the result accurately, the reporter should keep its conditions: the model is Claude Fable 5, the effort setting was Max, the benchmark is Cursor's, and the new high is as reported in July 2026.